**Q: Sentry's MCP server rejects the OAuth token for our SSO org. My plan is to store a Sentry org auth token in the Managed Agents vault instead. That should work, shouldn't it?**

It won't work. An org auth token or internal integration token is the fix such orgs expect, but it reaches `mcp.sentry.dev` only in this form:

```
Authorization: Sentry-Bearer <token>
```

`Sentry-Bearer` is a fixed scheme of that server, and no org can change it. The Claude Managed Agents vault cannot send it, because its MCP credentials always use `Authorization: Bearer <token>`. Anthropic's Sentry triage quickstart, in the claude-quickstarts repository, states that there is no in-vault workaround. Its README gives the details and a `sentry-cli` alternative under "Known limitations".